**Shape of `sources` in Get Slack Workspace**

`sources` names the settings level behind each value in a response from Get Slack Workspace (`GET /v1/organizations/claude_tag/slack_workspaces/{id}`), a beta Claude API endpoint for Claude Tag. The example response gives it one member per setting. Each member is an object with a `type`, such as `"slack_channel"` paired with a `slack_channel_id`. The exception is `instructions`, which is an array of those objects. Two members are excerpted here:

```json
"model": {
  "slack_channel_id": "slack_channel_id",
  "type": "slack_channel"
},
"instructions": [
  {
    "slack_channel_id": "slack_channel_id",
    "type": "slack_channel"
  }
]
```